Anthropic's Claude for Manufacturing plugin includes the `daily-production-report` skill, which reports OEE (availability, performance and quality) per asset or line each morning. For an asset that appears in the plan but has no output data, the skill is explicit that the asset is unreported, "not 0% OEE". Claude names the asset, excludes it from averages, and says in the report that it has been excluded.